**Q: Quick way to tell whether my traces are formatted right for the `/claude-api hillclimb` report?**

Inspect one transcript. What you look for depends on which builder made the report.

With the full viewer (`build-report.mjs`), open a transcript in `report.html` and confirm it renders as distinct turn cards. A single blob of text means the spot-check failed.

With the lite builder (`build-report-lite.mjs`), follow one of the links to a trace file, the stored conversation for an eval case, and confirm that it is a JSON list of `{role, content}` turns.

Do this along with the checks on each new round's metric and performance columns.